**Q: I'd like to run my own timing code around every request the Anthropic SDK sends. Is the tool runner the place to hook in?**

SDK middleware is the better fit. It is a hook in the Anthropic SDKs that runs your code before each request is sent and again after its response is received.

The tool runner has another job. That SDK helper drives the tool-use loop: when Claude calls one of your tools, the runner executes it and sends the result back.

If your timings reveal a slow tool, look at async tools in the Messages API. They let you answer the slow call right away so that Claude keeps working, and you send the tool's actual result when it is ready.